Claude for PowerPoint can generate a full deck from a natural language description. The user opens a blank deck and describes the goal, for example "Create a 10-slide deck walking through our market entry hypotheses." The add-in then builds a draft with a logical structure and professional defaults, which the user can refine. Claude for PowerPoint is generally available to Pro, Max, Team, and Enterprise plans.